# Worked example: reading one spend limit from the Claude API

An administrator lists the organization's spend limits with the beta List Spend Limits endpoint. (For a Claude Console organization this call is in an early access preview, requested through the Anthropic account team.)

```bash
curl https://api.anthropic.com/v1/organizations/spend_limits \
    -H 'anthropic-version: 2026-10-21' \
    -H 'anthropic-beta: spend-limit-reads-2026-09-26' \
    -H "Authorization: Bearer $ANTHROPIC_API_KEY"
```

One entry in `data` includes these fields, with `id`, `created_at` and `updated_at` omitted here:

```json
{
  "type": "spend_limit",
  "amount": "50000",
  "currency": "USD",
  "period": "daily",
  "is_enabled": true,
  "scope": {"type": "user", "user_id": "user_01WxYzAbCdEfGhJkMnPqRsTu"},
  "auto_raise": {
    "expires_at": "2019-12-27T18:11:19.117Z",
    "reverts_to": {"amount": "50000", "type": "amount"},
    "spend_limit_increase_request_id": "spend_limit_increase_request_id"
  }
}
```

The outer `type` is `spend_limit` on every such object. The `type` inside `scope` does a different job: it tags which variant of the union is present, and the `user` variant identifies its target with `user_id`.

Reading `amount`, `currency` and `period` together gives $500.00 per day, because USD amounts are in cents and the cap applies within each period. The other possible periods are `weekly` and `monthly`.

A non-null `auto_raise` shows that this is a Claude Enterprise member's per-user limit, the only kind that can have a raise. The member's increase request was approved automatically, and Anthropic reverts the limit some time after `expires_at`. The field is read-only and is `null` when no raise exists.

In a full response, `id` has the form `spl_...`, and `created_at` and `updated_at` are RFC 3339 datetimes marking creation and last modification.